**Redacting over raw HTTP: a `DELETE` on the version URL, I presume? And a field update to archive the store?**

Both are `POST` requests to action suffixes in the HTTP API for Claude Managed Agents memory stores (public beta):

```
POST /v1/memory_stores/{memory_store_id}/archive
POST /v1/memory_stores/{memory_store_id}/memory_versions/{version_id}/redact
```

Redact scrubs the content from one historical memory version while keeping its audit trail. Archive applies to the whole store and has no unarchive: an archived store can't be attached to new sessions and rejects new memory writes. Send the `agent-memory-2026-07-22` beta header with these requests, and leave out `managed-agents-2026-04-01`, because sending both headers on a memory store request returns a 400.